**Moving a Claude Haiku 5.5 app to Amazon Bedrock: which model string?**

*Our config has `claude-haiku-5-5` from the Claude API. A teammate says Bedrock wants something else, and I see two AWS-sounding options. Confused.*

Your teammate is right about Bedrock. Claude Haiku 5.5 has two Bedrock identifiers:

- Amazon Bedrock: `anthropic.claude-haiku-5-5`
- Amazon Bedrock (bedrock-runtime): `global.anthropic.claude-haiku-5-5`

Claude Platform on AWS is a separate platform, and it keeps the plain `claude-haiku-5-5`. That unprefixed ID also applies on the Claude API, on Microsoft Foundry, and on Claude Models on Google Cloud, in both the Google managed and the Anthropic managed versions. So the only deployments whose config value changes are the two Amazon Bedrock ones, and the `global.` prefix belongs to bedrock-runtime.